Ten customers mean ten approvals when a company holds the key and bucket itself and its end users exchange open-ended prompts and output with Claude. Eligibility is required of every one of them, and onboarding consists of getting Anthropic's approval for the customer's user profile, an API record that identifies whose requests are whose. Open-ended input and output make the offering promptable under Enterprise Frontier Safeguards (EFS), which is in beta for customer traffic and which only some approved companies can offer for promptable products.